To invite someone to a Claude Enterprise organization, or to take back an invite, IT can make a request from its own systems. Sending and withdrawing are the two invite operations that Anthropic listed in the Claude changelog on July 14, 2026. Both belong to the user management beta of the Admin API, alongside operations for members, groups and custom roles.